**When my company's skill scanner checks an upload, does that happen inside my own Claude chat?**

No, it happens somewhere else. Skill and plugin scanning, the Enterprise plan feature that checks third-party skills and plugins for malicious content when someone uploads or edits them, processes the contents in a secure, isolated environment. That environment is kept separate from your normal Claude sessions.

The feature is available on Enterprise plans in Claude, Claude Cowork, and Enterprise plugin marketplaces. It runs in the background, and most scans finish in about one to two minutes. Organizations that use customer-managed encryption keys (CMEK), zero data retention (ZDR), or HIPAA configurations don't get the scan at all, so they install skills and plugins without this step.